An airline's maintenance group has three internal MCP (Model Context Protocol) servers offering 120, 90, and 60 tools. A developer plans to give one Claude agent all of them, plus shell and file access.

The total is too large for Claude Managed Agents (beta). When a self-hosted sandbox worker wraps MCP servers, each server tool is declared separately as a custom tool in the agent's `tools` array, and that array holds 256 entries at most. Every wrapped tool takes one entry. The built-in toolset, declared with type `agent_toolset_20260401`, takes one more.

Here the count is 270 wrapped tools plus the toolset, or 271 entries. With the built-in toolset included, 255 entries remain, so at least 15 tools must be dropped. The developer should declare only the tools the agent is intended to use, which is also the recommended practice for any wrapped server.